**Q: Requests I review often list several diagnoses, some of them just comorbidities. My understanding is that the anthropics/healthcare prior auth skill separates those out and specifically checks the main diagnosis. Have I got that right?**

Yes. In the Code Alignment Check (Step 7) of the Prior Authorization Review skill's Intake & Assessment subskill, the submitted ICD-10 diagnosis codes are compared with the codes that the coverage policy covers. The skill then tells Claude to display a code alignment summary that shows which ICD-10 codes match the policy's covered indications, meaning the diagnoses it covers, and which are secondary or comorbidity codes. Claude is also instructed to confirm that the primary diagnosis is covered.